Buyers at a coffee importer work in Teams, its sourcing staff abroad use WhatsApp, and the lone developer dreads writing a separate harvest-research bot for each group. The Chat SDK quickstart for Claude Managed Agents (beta) is the fitting starting point. It lives at `managed-agents/chat-sdk` in the `anthropics/claude-quickstarts` GitHub repository and ships as a research analyst in a browser chat built with Vercel's Chat SDK. The browser is only the initial surface: swapping the Chat SDK adapter moves the same handler to Slack, Teams, Discord or WhatsApp. The developer can get the assistant working in the browser, then change the adapter for Teams or WhatsApp and keep the handler. A managed session runs the agent loop server-side, with one persistent session for each conversation.